**Troubleshooting a Claude plugin during development**

Most tools for building and checking a Claude plugin (a package that brings a product or workflow into Claude) come with Claude Code, Anthropic's command-line coding tool. Install it before working through the entries below. The people who use your plugin don't need Claude Code.

**You suspect a mistake in the manifest or a component file.**
Run `claude plugin validate` in your terminal. It checks the manifest and the component files, and the time to run it is before you push.

**You want to try a skill or command, but the plugin isn't in a repository yet.**
Start Claude Code with `claude --plugin-dir`, which loads the plugin from a local folder. You can exercise its skills and commands in that session without pushing anything.

**You can't tell whether the plugin improves Claude's results.**
Write eval cases and run them with `claude plugin eval`. The command compares what Claude produces with your plugin against what it produces without it. Every run is a real model call, so it counts against your plan's usage or adds to your API bill.

**You wonder whether a skill takes up too much context, or whether Claude invokes it at all.**
Type `/skill-doctor` inside a Claude Code session. For each installed skill, it reports the context cost and how often Claude has invoked that skill.

The first three are terminal commands that begin with `claude`, while `/skill-doctor` is entered from within a running session.